The deid component is one of two parts of the Deid plugin for Claude, made by roselabs. Its description says when to use it: when the user asks to work on the document open in the Deid application, or asks to de-identify a file before working on it. De-identifying here means replacing names and other personal information with placeholders. The plugin requires the Deid application on a Mac.